**What the default `settingSources` behavior loads in the Claude Agent SDK**

`settingSources` (spelled `setting_sources` in Python) is the option that determines which filesystem settings the Claude Agent SDK reads. When a `query()` call omits it, the settings that get loaded include the following:

- `~/.claude/settings.json`
- `.claude/settings.json`
- `.claude/settings.local.json`
- CLAUDE.md files
- custom commands

These come from the user, project, and local settings, the same set that the Claude Code CLI loads.